**Can my MCP server leave out `cacheScope`? I assumed it defaults to public.**

No, the field is required. In Model Context Protocol proposal SEP-2549 (created 2026-04-09), `cacheScope` controls who may cache a result such as a `tools/list` or `resources/read` response. The proposal makes it required because there is no safe default for older servers: the server must explicitly declare the intended scope to prevent unintended caching of user-specific data. Use `"public"` when the response has no user-specific data, so any client, shared gateway or proxy MAY cache it and serve it to any user. Use `"private"` when only the requesting user's client MAY cache it. The SEP is a historical record, and the current specification is authoritative.